Marta runs a small bakery and has started using Claude to draft supplier emails. She wants to learn to use it properly, but she has no patience for creating yet another login or clicking through a learning site between batches of bread.

Anthropic's free learning site for Claude is Claude Academy, at academy.claude.com, and the Claude Academy connector brings it into her chat. With the connector in place, Claude can search Academy's courses, tutorials, and use cases and read them to her in the conversation. She needs no account and no sign-in, and the connector is read-only. Marta can ask for a course on a topic or have Claude open a tutorial and work through it with her. Each answer includes a link back to academy.claude.com, so she can continue on the site later.